**The Tools section of the MCP Inspector**

The Tools section of the MCP Inspector is where the tools of a Model Context Protocol (MCP) server get tested. Selecting a tool opens its testing interface. The developer fills in the required parameters and runs the tool to see the results, using "Execute Tool" in version 2 or "Run Tool" in version 1. The inspector is built into the Python MCP SDK and works in the browser.